To put documentation edits up for review in GitBook from the agent, the flow starts with a change request, continues with pushing content (both an update to an existing page and a brand-new page), and includes asking for reviewers. Claude runs this through the GitBook MCP server using cr-create, one of the skills in the GitBook plugin on the Claude Marketplace.